**Parent key, grouped by project and `model`, two days only. That's under the limit, right?**

The range isn't the obstacle; the `model` dimension is. In the Claude usage and cost analytics API (beta, header `analytics-usage-cost-2026-08-24`), a parent organization's key can group by `claude_project_id` in just one configuration:

- no other dimension in `group_by[]`
- `time_bucket_width` set to `1d` or left unset
- a range of at most 31 days

The option of adding a dimension such as `model` for up to 3 days isn't available to the parent's key, and neither are `1h` or `1m` buckets. Breaking a limit returns a `400` error. `cost_type` and `token_type` don't count as other dimensions. If you set `time_bucket_width` to `1d` explicitly, `ending_at` is required. Every organization that the request reads also needs access to project tags.